The emergency exception in Anthropic's government request policy lets Anthropic disclose information about customers or end users of its services without the valid legal process, such as a validly issued subpoena or warrant, that it otherwise requires. Two conditions define it. First, Anthropic believes there is an emergency that may result in imminent physical harm or death. Second, providing the information without delay may avert that emergency. The exception depends on both conditions together.